The founder of a grant-writing assistant budgets from a spreadsheet built for Claude Fable 5.1 and wonders whether upgrading will raise costs.

Per token, input and output get cheaper. Claude Fable 5.1 and Claude Mythos 5.1 charge $10 USD per million input tokens and $50 USD per million output tokens. Claude Fable 5.2 and Claude Mythos 5.2 share one lower price list:

| Item | USD per million tokens |
| --- | --- |
| Base input | $8 |
| 5-minute cache writes | $10 |
| 1-hour cache writes | $16 |
| Cache reads | $0.20 |
| Output | $40 |

One million base input tokens plus one million output tokens total $48 on Claude Fable 5.2, against $60 on Claude Fable 5.1. The spreadsheet also needs the two cache write rates and the cache read rate if the assistant caches its prompts.